**How much tuning did Claude Code's auto mode need at Garner Health?**

Very little. Auto mode in Claude Code uses a classifier to evaluate each action an agent wants to run and to block those that look potentially harmful. At Garner Health, according to Anthropic's August 2026 account, that classifier has needed little tuning out of the box. Evan Magnussen, the company's platform engineering manager, made one adjustment: he configured auto mode not to approve actions that communicate with other people, such as sending Slack messages or emails.